**One hostname, several APIs**

A single hostname can front more than one API, so allowing it for one purpose allows a host that also serves others. The self-hosted Agent Proxy for Claude Code needs such shared hosts excluded wherever sessions act as the proxy's cloud identity, meaning the `allowed_hosts` of `gcp_access_token` and `aws_credentials` entries. Exclude them even after turning on best-effort blocking with the `SELF_HOSTED_AGENT_PROXY_BLOCK_DANGEROUS_CLOUD_CALLS` environment variable. An example is `www.googleapis.com`, the host for several Google APIs.